A freelancer finished a project, uninstalled the Claude Code extension from VS Code, and assumed her old conversations and configuration went with it. Later she finds folders under `~/.claude` still full.

Uninstalling the Claude Code VS Code extension leaves Claude Code's data on the computer. Sessions stay in `~/.claude/projects`, and settings stay in `~/.claude/settings.json`. The Claude Code CLI reads both locations too, so they are shared with it.

To delete one project's sessions and related local data, she runs this command, which needs the standalone CLI:

```bash
claude purge
```

Settings are cleaned individually: to remove a setting, she opens `~/.claude/settings.json` and deletes its key. Because the CLI reads the same file, she should keep any keys she still wants for terminal use.